Consensus, the Claude marketplace connector for peer-reviewed scientific literature, states its intended audience in its listing. It says the connector is built for students, researchers, clinicians, and educators, as well as "anyone who wants answers grounded in published research." These users ask research questions in plain language and receive the most relevant studies.